**I had to close my terminal while Claude Code was halfway through a `/goal`. I assume it's gone and I need to retype the condition?**

You don't need to retype it. A goal, the completion condition you set with `/goal`, returns with the session if it was still active when the session ended. Resume with `--continue`, with `--resume`, or from the session picker, and the goal is restored.

Two details matter. First, the goal's turn count and timer do not carry over; both reset on resume. Second, restoring a goal from the picker that `claude --resume` opens requires Claude Code v2.1.239 or later, so check your version if you pick sessions that way.